**Missing keys, `null`, empty lists and raw data**

The API can treat a missing key and a `null` value differently, so a client library omits a value by leaving its key out. An empty list must not be taken as absent either. Typed properties cover only what the current SDK version models, which is why API output reused in a new request travels as raw data. Lists and maps passed in by a caller are copied, so helper code leaves the originals unchanged. All of this is required by Anthropic's anthropic-sdk-rust CLAUDE.md.